**Files API use cases on self-hosted Claude Managed Agents**

The Files API, a preview feature of self-hosted Claude Managed Agents, suits three situations:

* You hold images or documents that an agent should read.
* You want an agent to work on files inside its sandbox and hand back the results.
* You want one file to serve several messages or sessions with no repeat upload.

The API stays unavailable until the server has a file store, meaning a bucket or, for servers on one host, a directory.